Getting a greeting back from Claude in PHP over Amazon Bedrock takes a client, a `create` call and a read of the first content block. The request uses named arguments:

```php
$message = $client->messages->create(
    maxTokens: 1024,
    messages: [['role' => 'user', 'content' => 'Hello!']],
    model: 'us.anthropic.claude-opus-4-6-v1',
);
echo $message->content[0]->text;
```

The latest SDK's default API version, `2026-10-21`, can trigger a 400 error on this 4.6 model, so keep an earlier SDK pinned. To build `$client` from a bearer token and then a region, Anthropic's PHP SDK provides `Bedrock\Client::withApiKey('your-bearer-token', 'us-west-2')`.